**Switching away from Claude Sonnet 5.6 and back again**

To let Claude Sonnet 5.6 pick up its earlier reasoning after another model has handled some turns, keep the full history in every request, including its thinking blocks. The Claude API removes those blocks from requests sent to models that they don't carry over to, and Claude Opus 5.6 is the only other model that receives them. Developers used to Claude Sonnet 5.5, whose blocks reach several other models, should expect this narrower reach. With the history intact, the blocks are there for Claude Sonnet 5.6 when you switch back.